`CLAUDE_CODE_BRIDGE_SESSION_ID` is an environment variable that Claude Code sets on its own, starting in v2.1.199. It is present in Bash tool subprocesses and hook command subprocesses for as long as the session has an active Remote Control connection, and Claude Code removes it once that connection ends. The value is the session ID in `session_` form, which matches the identifier in the session's `claude.ai/code` URL. Cloud sessions use a different variable, `CLAUDE_CODE_REMOTE_SESSION_ID`.

```bash
echo $CLAUDE_CODE_BRIDGE_SESSION_ID
```